A senior engineer at a software agency is preparing a workshop on getting Claude to read documents. One slide compares two ways to hand over a PDF: putting the file's contents in the request, or uploading it once and pointing to it by ID. The draft slide has a row labeled "HIPAA" with "eligible" in both columns.

One of those cells is wrong. For Claude's PDF support, HIPAA eligibility follows the delivery method. It applies to PDFs sent inline through the Messages API, and it does not apply to PDFs sent through the Files API, the upload route in which a message refers to a stored file by `file_id`.

The first `source` value below carries base64 data in the request itself. The second is the Files API form, which the eligibility does not cover:

```python
{"type": "base64", "media_type": "application/pdf", "data": pdf_data}
{"type": "file", "file_id": file_upload.id}
```